During code review at a car-wash franchise software company, a teammate flags a wildcard: could a franchisee's role, allowed `aws-external-anthropic:*` on a single workspace ARN, create extra workspaces or register encryption keys?

On Claude Platform on AWS it cannot. The wildcard does include account-scoped IAM actions, but the workspace ARN constraint silently filters them out. Among those dropped are `CreateWorkspace`, `ListWorkspaces`, the encryption key actions and the account-scoped telemetry destination actions.

Two abilities remain, and the reviewer should note them. The role can attach an already-registered encryption key to its own workspace through `UpdateWorkspace`. Given a telemetry destination's ID, it can also add its own workspace to that destination or remove the workspace from it.

Creating workspaces for new franchisees belongs to a provisioning role that is allowed `CreateWorkspace` and `ListWorkspaces` on `Resource: "*"`.